**Q: I was scrolling through our Claude activity data and found an event called `user_consent_recorded`. What counts as a consent here? I'm also curious whether accepting the Commercial Terms would show up this way.**

A: It does. In the Claude Compliance API activity feed (`GET /v1/compliance/activities`), `user_consent_recorded` means a user granted a consent for a specific entity. One example is consumer health consent for an MCP server. Three string fields are required: `consent_type` says what was consented to, while `entity_id` and `entity_type` describe the entity that the consent is for. When the organization's primary owner accepts the Commercial Terms, `consent_type` is `commercial_terms`. That value is one example of a consent type rather than the complete list.